Clients and load balancers aren't the only sources that need port 8400, the API's port on self-hosted Claude Managed Agents server pods in Kubernetes. Sandboxes and the dispatcher in namespace `cma` must get through as well, and so must pods labeled `anthropic.com/role: environment` in namespace `cma-server`. Allowing all three kinds of source becomes the job of your own network policies when you keep your limit on that port during the egress gateway (`cma-egress`) install, which you do with `egressGateway.ownAPIPortPolicy: true`.